Caffeine, an AI app builder with a connector in the Claude marketplace, claims in its listing that every upgrade to an app is checked "so a change can't silently lose your data." The listing goes on to describe the overall result as "tamperproof serverless software with safe upgrades and no vendor lock-in," and says that the user's software and data stay theirs.